The "Try speaking out loud" exercise in Claude Academy's AI Fluency for Scientists (beta) has the learner pick a recent work problem, or something they have been struggling with. It must be one that their own data-sharing rules allow them to discuss. Without planning what to say, the learner sets a timer for two minutes and dictates to Claude until it goes off. They don't tidy their thoughts first, and they say whatever comes to mind, such as why the problem matters, what they have tried and what worries them.